Forecasting a full month of Zoom Video SDK usage partway through it can be done with a straight-line extrapolation: usage so far, divided by today's day of the month, times the month's total days. Feeding that total into the tiered cost function `estimateMonthlyCost` yields the projected cost. The Zoom plugin, partner-built and kept in anthropics/knowledge-work-plugins, packages this in its "Minutes Calculation for Billing" guide as `projectMonthlyUsage(currentUsage, dayOfMonth, daysInMonth)`.

```javascript
function projectMonthlyUsage(currentUsage, dayOfMonth, daysInMonth) {
  const dailyAverage = currentUsage / dayOfMonth;
  const projectedTotal = dailyAverage * daysInMonth;
  
  return {
    currentUsage,
    dailyAverage: Math.round(dailyAverage),
    projectedMonthlyUsage: Math.round(projectedTotal),
    projectedCost: estimateMonthlyCost(projectedTotal)
  };
}
```